`type: String` and `type_In: [String]` filter the TRES Finance `subTransaction` GraphQL query by sub-transaction type (FinancialAction). They take lowercase values such as `"gas"` or `"reward"`. The tres-rollup-rules skill in the TRES Finance plugin for Claude Code warns that this casing is the opposite of the `subtxType` enum in the rollup rule mutation, which is UPPERCASE. Grouping on the same field works as well:

```graphql
groupBy: ["type"]
```